A role-based system prompt assigns Claude a specific role before it handles a request. For financial analysis, it produces a more detailed, structured and actionable result than prompting Claude with no specific role. The claim comes from a reference answer, the expected response used for grading, in the evaluation set of the July 2024 Claude Cookbook guide "Retrieval augmented generation". That guide dates from the Claude 3 era, and its recorded run used Claude 3 Haiku and Claude 3.5 Sonnet.